**Q: What exactly falls under the queue update and queue delete scopes in Zoom Contact Center? Just editing and removing queues?**

Each OAuth scope covers more than that, according to the granular scopes reference in the Zoom plugin for Claude, found in `anthropics/knowledge-work-plugins`.

`contact_center:update:queue:admin` is listed for three endpoints: updating a queue, updating a queue's interrupt settings, and assigning a queue menu based interrupt.

`contact_center:delete:queue:admin` is listed for four: deleting a queue, batch deleting queues, deleting a queue's interrupt menu configuration, and deleting an attendee from a scheduled callback event.

Removing one attendee from a callback event therefore calls for the same scope as deleting whole queues.